**Q: A user attached a Word file in Claude for M365, but our telemetry counted it as "other". Surely Word files are documents?**

The MIME type decides the category. On the per-turn `agent.query` span in the OpenTelemetry audit trail, `file.upload.document_count` counts `application/pdf`, `application/json`, `application/xml`, any `text/*` type, and any MIME type that contains `document`, `spreadsheet`, or `presentation`. The types of .docx, .xlsx, and .pptx files match that rule.

`application/msword` and `application/vnd.ms-excel` contain none of those words, so files with those types count under `file.upload.other_count`. Images, with MIME type `image/*`, have their own counter, `file.upload.image_count`.